Eight differentiation rules govern every English language arts lesson that Claude adapts into below-, at- and above-level tiers with Anthropic's K-12 teacher skills, and Claude is told to apply all of them each time rather than a selection. These rules sit in a subject-specific pedagogy file that is loaded when the lesson's subject is ela. That file is `references/ela.md`, which belongs to the `k12-lesson-differentiation` skill in the k12-teacher-skills repository on GitHub.